**Q: After a Zoom RTMS socket drops, how long do I have to get back on?**

The answer depends on which of the two RTMS WebSockets dropped. For the signaling connection, which handles authentication, session control and heartbeats, the reconnection window is 60 seconds. The media connection, which delivers audio, video, transcript, chat and screen share data, has a window of 65 seconds. These figures come from the RTMS connection architecture guide in the partner-built Zoom plugin for Claude, found in Anthropic's `anthropics/knowledge-work-plugins` repository. RTMS does not reconnect automatically, so your own code has to make the attempt; the guide's example does it with exponential backoff capped at 30 seconds.